`user_location` applies to `web_search` only in Claude Managed Agents. Its `type` is `"approximate"`, and at least one optional field must accompany it: `city`, `region`, `country` as a 2-letter uppercase ISO 3166-1 code, or `timezone` as an IANA name. A country alone is enough:

```json
{
  "type": "web_search",
  "name": "web_search",
  "enabled": true,
  "user_location": { "type": "approximate", "country": "US" }
}
```

In the Claude Console, this object is set in the agent's **Raw** view; the agent form offers allow-list and block-list controls for the web tools.